**In-line documentation patterns (plugin-dev)**

"In-Line Documentation Patterns" is a part of the documentation-patterns reference in the plugin-dev plugin's command-development skill. It describes three patterns for Claude Code slash commands: commented sections, inline explanations, and decision point documentation. Each uses HTML comments within the body of the command. Commented sections label the parts of a multi-step command, inline explanations say why a step exists, and decision point documentation marks a pause for user confirmation.